**`ZOOM_COBROWSE_SESSION_TOKEN`**

`ZOOM_COBROWSE_SESSION_TOKEN` is listed as a runtime-only value in the Cobrowse SDK reference of the Zoom plugin for Claude, found in `anthropics/knowledge-work-plugins`. It is kept apart from the standard `.env` keys, which are `ZOOM_SDK_KEY`, `ZOOM_SDK_SECRET` and `COBROWSE_BASE_URL`. The reference attaches a conditional storage rule to its runtime-only values: "If your implementation mints short-lived tokens, store them in memory/cache only." The rule applies to implementations that mint such tokens.